**In VS Code, Claude used to decide whether a subagent ran in the background. Now they all seem to. What happened?**

Claude Code 2.1.302 (October 16, 2026) removed that choice. The desktop app and VS Code were changed to always run the main conversation's subagents in the background, matching what the terminal does, instead of leaving the decision to Claude.

Nested calls were handled differently in the same release. When a subagent makes its own Agent calls, those began running in the foreground by default in `claude -p`, the Agent SDK, the desktop app and VS Code. In VS Code, then, a subagent started by your main conversation runs in the background, while the agents that it calls default to the foreground.